Gong is a plugin listed in the Claude marketplace. It brings revenue insights drawn from Gong AI OS data into the workflows that teams run in Claude. According to its listing, the plugin helps teams do three kinds of work with that data: ask questions, generate briefs, and surface specific information. The information it is said to surface covers risks, objections, next steps and stakeholder context.